`NextMessage()` and the `Params` field complement each other on the Go SDK's beta tool runner for the Claude API. Stepping with `NextMessage()`, or iterating with `All()`, lets the code read each message in order to inspect or validate it. `Params` is a public field on the runner, and it lets the code adjust the next request. An application already built on the runner can therefore watch and steer the conversation while staying on it.